**Q: Three files are downloading at once. How do I keep Claude's view of pending ones fresh on each result?**

You don't refresh it. The browser use tool (`browser_toolset_20260801`) in the Claude API treats `state_changes`, part of the `browser_state` block, as a record of events and not as a list of transfers underway. Report `download_started` once per file, say nothing more while it runs, and report `download_completed` or `download_failed` once when it ends.

A single block may mention all three files, provided each `download_id` appears no more than once in it. That cap also decides the fast case: a file that begins and finishes inside one call gets only a `download_completed` entry, with no `download_started` beside it.